A tool that works with several Claude models, including the legacy Claude Sonnet 5, may need each model's limits before it builds a request. Copying those values by hand into a configuration file is one approach. Claude Platform also allows a program to retrieve limits and capabilities through a query, and the interface that serves this purpose is the Models API.